An independent software consultant plans to submit an improvement to Claude for Legal, Anthropic's project of reference agents, skills and data connectors for legal workflows. Before signing anything, he asks whether he is promising that his work will suit every purpose someone puts it to.

Section 6 of the Claude for Legal Individual Contributor License Agreement v2.2 answers him. Contributors provide their Contributions, meaning the original work they intentionally submit to Anthropic, PBC, on an "AS IS" basis, without warranties or conditions of any kind, either express or implied. The disclaimer includes, without limitation, warranties or conditions of title, non-infringement, merchantability, or fitness for a particular purpose.

Two exceptions apply. The "AS IS" basis holds unless applicable law requires otherwise or something else is agreed to in writing. Outside those cases, the consultant gives no warranty of fitness for a particular purpose.